**Which failed posture requests get an activity record?**

*I'm reconciling our client logs with `compliance_api_accessed` activities. Do only successful calls to the Compliance API's Security posture endpoint count?*

Success isn't the test. For `GET /v1/compliance/organizations/{organization_id}/security_posture`, a request made with a key for the parent organization, or a key for a single organization on Claude Enterprise, records one activity when it meets these conditions:

- It passes the key check.
- It passes the scope check, which needs `read:compliance_org_data` or `read:org_audit`.
- It passes the check of the required `anthropic-version` header.
- It carries no query parameter.

A request that meets all four is recorded whether it then succeeds or fails. In your reconciliation, expect activities for such requests even when your client received an error.